**One of my slow tools returns `tool_reference` blocks. Can it answer "running" first and deliver them afterward?**

No. With async tools on the Messages API, a running result (a `tool_result` with `status: "running"`) and a late result (a later `tool_result` for the same call) can't contain `tool_reference` blocks. That is the one difference in their `content`, which otherwise follows the rules for any `tool_result` block.

For a call that returns `tool_reference` blocks, skip the running answer. Let the tool finish, and then send those blocks in one final result as the call's first result. Nothing in a tool's definition marks it as async, so you can make this choice for each call.